A developer at a small startup ships her service as a container and pulls in dozens of third-party packages. She wants each build to tell her which flaws in those components matter most, without maintaining a separate ranking process.

A practical tip in Anthropic's post "Preparing your security program for AI-accelerated offense" covers this case. For container images and dependency manifests, Anthropic notes that several open-source scanners run as a single continuous integration step. They annotate each Common Vulnerability and Exposure (CVE) with data from two places, so prioritization is built in.

One is the CISA Known Exploited Vulnerabilities (KEV) catalog, which lists vulnerabilities confirmed to be under active exploitation. The other is the Exploit Prediction Scoring System (EPSS), a daily-updated probability that a CVE will be exploited in the next 30 days. She can add one such scanner to her pipeline.